Spot-checking the failures is a check on the grader (the function that turns an output into a score) in an eval for a Claude API application. The developer reads a handful of outputs that the grader marked wrong and decides whether each one is truly wrong. When more than roughly one in ten look like grader errors, the grader gets fixed before any full pass is run. Skipping the fix means that the eval partly measures which variant matches the grader's blind spots.